To track operational efficiency and allow comparison with peers, four profit lines are each divided by Revenue. Gross Profit gives the Gross Margin (pricing power, production efficiency), EBITDA gives the EBITDA Margin (core operating profitability), EBIT gives the EBIT Margin (operating profitability after depreciation and amortization), and Net Income gives the Net Income Margin (bottom-line profitability). On the Income Statement, every margin percentage sits directly under its own line, such as Gross Margin % below Gross Profit. Claude adds them only on the user's prompt or the template's explicit requirement, under the 3-statement-model skill in Anthropic's anthropics/financial-services repository.